The system prompt's closing `cache_control` breakpoint is the recommended way to maximize cache hits when threshold compaction (Claude Messages API beta `compact-2026-01-12`, automatic summarization at a token trigger) is enabled. It makes the system prompt a cache entry separate from the conversation. When compaction then fires, the system prompt remains valid and is read from cache, and the compaction summary is the only new cache entry written. This holds across multiple compaction events in one conversation.